**Setting a goal and getting finished work from Claude**

When a user states a goal and Claude hands back finished, professional work, that is the arrangement Anthropic describes for Cowork. The motive behind the product, by Anthropic's account, was reach: it wanted the power of Claude Code to be available to everyone, and it built Cowork for that purpose.